Tens of thousands of tokens in and a few hundred out is the shape of a typical agentic turn, because the whole history travels with every request after a tool call. Only the new material is charged at full input price. The history is billed as cache reads, and the response at the output price. On a subscription those prices stay out of view, yet identical requests are what consume usage limits. Lydia Hallie describes this billing pattern for Claude Code in "Maximizing the value of your Claude Code sessions" (August 14, 2026).